Yuki's demo for a cycling club prints Claude's reasoning before a weather lookup. It runs on the Claude API with Claude Sonnet 5.5 and usually works, but now and then it crashes because the list of reasoning blocks is empty.

This comes from adaptive thinking (`"type": "adaptive"`), where the effort setting controls how hard the model thinks. Claude Sonnet 5.5 occasionally skips thinking even at `"xhigh"` effort on a tool-use request, so code shouldn't assume that a `thinking` block exists. If she needs one, her Python code can check and retry a few times:

```python
for _ in range(3):
    response = client.messages.create(
        model="claude-sonnet-5-5",
        max_tokens=16000,
        thinking={"type": "adaptive", "display": "summarized"},
        output_config={"effort": "xhigh"},
        tools=tools,
        messages=[{"role": "user", "content": question}],
    )
    thinking_blocks = [b for b in response.content if b.type == "thinking"]
    if thinking_blocks:
        break
```

All three attempts can still come back without one, so the code after the loop should handle an empty `thinking_blocks`.